**Porting a hand-built report URL to the Go SDK, Java SDK or `ant` CLI**

Suppose a script builds this query by hand for the Usage and Cost Analytics API, using the beta project and project tag parameters (beta header `analytics-usage-cost-2026-08-24`):

```
group_by[]=tags.claude_project[region]
claude_project_ids[]=claude_proj_...
tags[claude_project][team][]=R%26D
tags[claude_project][team][]=
```

The three parameters map across like this:

| Parameter | Go | Java | CLI | What to pass |
| --- | --- | --- | --- | --- |
| `group_by` | `GroupBy` | `groupBy` | `--group-by` | The text after `group_by[]=` |
| `claude_project_ids` | `ClaudeProjectIDs` | `claudeProjectIds` | `--claude-project-id` | Project IDs |
| `tags` | `Tags` | `tags` | `--tags` | Keys and values nested under `claude_project` (Go `ClaudeProject`, Java `claudeProject`) |

1. Pass `tags.claude_project[region]` as the group-by value. It keeps its `tags.` prefix, which belongs to grouping. The `tags[` prefix belongs to filters.
2. Undo your encoding. The script wrote `R%26D` because a hand-written URL needs spaces and characters such as `&` or `+` encoded in values, and `+` or `=` encoded in keys. The SDK and CLI encode for you, so pass `R&D`.
3. Turn the empty entry, which selects usage with no value for the tag, into an empty string. In JSON the filter is `{"claude_project": {"team": ["R&D", ""]}}`. Check that the key exists first: on a key that your organization hasn't created, an empty entry matches all usage.
4. Carry over every project ID. An upgraded project needs one entry for each of its IDs.
5. Drop cURL's `-g` option, which only made cURL send the brackets as written.

The port doesn't hide anything from request logs. The SDK and CLI place these same forms in the URL, so the filter's keys and values can still appear there.